Lane bookings at a bowling alley live in a scoring console that only accepts clicks, so Claude operates it through computer use, the feature that lets Claude act on a screen. The Python call for Claude Opus 5 tells the API how big the monitor is:

```python
client.beta.messages.create(
    model="claude-opus-5",
    max_tokens=4096,
    betas=["computer-use-2025-11-24"],
    tools=[
        {
            "type": "computer_20251124",
            "name": "computer",
            "display_width_px": 1024,
            "display_height_px": 768,
        }
    ],
    messages=[{"role": "user", "content": "Reserve lane 4 for 7 pm."}],
)
```

For Claude Opus 5.6 on the Claude API, the request gets shorter. The `betas` list goes away, the call becomes `client.messages.create`, and the tool entry carries only a type, with no `name` and no display size:

```python
client.messages.create(
    model="claude-opus-5-6",
    max_tokens=4096,
    tools=[{"type": "computer_toolset_20260801"}],
    messages=[{"role": "user", "content": "Reserve lane 4 for 7 pm."}],
)
```

Keeping the old entry isn't an option, because Claude Opus 5.6 answers `computer_20251124` with a 400 error. The code that executes Claude's actions needs updating for the toolset as well.